**Q: Building an MCP client that reads from the official registry. Any library planned, or raw API calls forever?**

A library is among the goals. The charter of the MCP Registry Working Group sets as a success criterion that at least one client SDK is available for consumers of the MCP Registry. Either kind satisfies the criterion: a generated SDK or a maintained one. These client libraries are meant to make it easy for Model Context Protocol clients and for sub-registries, which further distribute server metadata, to integrate with the registry API. Treat it as an objective and not a shipped package, because the charter lists client SDK generation and publication as Ideating, with a target date of Q3 2026.